**How do I stop self-hosted Claude Managed Agents from keeping its per-reply records, and what happens to the existing ones?**

Set `store.model_request_retention_days` to `0`. These records, kept for 45 days by default, link each model reply to its session. A value of `0` stops new records and permanently deletes the existing ones from your database, usually within 2 hours of the last restart. Database backups still keep their copies.

The cost is traceability: with the records gone, the server can't find the session behind a reply. Before you apply the setting, upgrade every server to the latest release, because an earlier release fails to start with it. Then set the value and restart your servers.